A group leader has budget to order DNA for only a handful of designed binders, and the choice is due this week. He asks what still has to be run before he commits.

The binder-gauntlet skill in the anthropics/life-sciences repository has an order of work for when time is short, with a stage before the final pick. It first completes A1 (independent re-prediction of each complex) and A2 (refolding the binder alone) on every design still kept, including with the predictor that was held back from selection. It then applies the A4 consensus rule, which is stated before looking at results and applied uniformly; once used for selection, it is no longer an independent check. After that, the leads get A9 (native-context checks such as glycosylation near the footprint), A6 (the specificity and cross-reactivity panel) and A7 (binding-dead control mutants).